**Q: A teammate warned me that switching off the ultracode keyword in Claude Code kills workflows altogether. We depend on our saved workflow commands. Is he right?**

He is mistaken. This entry in Claude Code's settings.json affects one thing only, namely whether the word `ultracode` typed in a prompt starts a dynamic workflow:

```json
{
  "workflowKeywordTriggerEnabled": false
}
```

Three things stay unaffected: the `ultracode` effort setting, the `/workflows` command, and your saved workflow commands. Your team can keep running those as before. The change you will notice is that the word becomes ordinary text in a prompt. Your teammate may be thinking of `disableWorkflows`, a separate key that does turn off dynamic workflows and the bundled workflow commands.